# How to confirm whether Claude Code compacted an idle conversation

Idle compaction summarizes a long Claude Code conversation while you are away. Follow these steps when you can't tell whether it ran.

**Step 1: Look for the notice.** The terminal prints a line beginning `Compacted while idle, before the prompt cache expired`. The VS Code chat panel shows text that includes `a summary written while you were away`. The desktop app puts that text in a row whose label includes `Claude Code notice`; switch to the Verbose view mode if you can't see it.

**Step 2: Rule out an override.** The environment variable `DISABLE_AUTO_COMPACT` switches off auto-compaction for a session and takes idle compaction with it.

**Step 3: Verify every requirement.** Missing any one prevents the default behavior.

* The session is an interactive terminal, the VS Code extension's chat panel, or the desktop app's Code tab running on your machine or over SSH.
* `autoCompactEnabled` is on, and in the VS Code chat panel and the desktop app `precomputeCompactionEnabled` isn't `false`.
* The one-hour prompt cache TTL (time to live) applies to the conversation.
* Roughly an hour went by since the last request, with the computer awake until then.
* The context reached the threshold, 200,000 tokens by default.

**Step 4: Adjust the threshold if size was the obstacle.** A conversation on a 200K context window auto-compacts short of 200,000 tokens, so it needs a lower number to qualify:

```json
{
  "env": {
    "CLAUDE_CODE_IDLE_COMPACT_MIN_TOKENS": "150000"
  }
}
```

Supply a positive whole number. Anything under `100000` is treated as `100000`, the lowest threshold.